A research agent built on the Claude Managed Agents beta might need local search results, shorter fetched pages and a fixed set of sites. Localization comes from `user_location`, the size cap from `max_content_tokens`, and site control from `allowed_domains` or `blocked_domains`. Turning the tool off entirely is a matter of `enabled`. All of these belong on the toolset's `configs` entry for `web_search` and `web_fetch`. Under `limited` networking, remember that the environment's `allowed_hosts` constrains these two tools in addition to the domain settings.